An architecture firm wants a small detail card in its project portal: document name, kind of file, size, creation date and expiry date. Oskar, the front-end developer, has been copying those values into a spreadsheet by hand for drawings and specifications stored with the Claude API's Files API.

He can fill the card from the Get File Metadata endpoint, `GET /v1/files/{file_id}`, which returns a `FileMetadata` object describing one file. The example 200 response for this endpoint contains eight fields: `id`, `created_at`, `filename`, `mime_type`, `size_bytes`, `type`, `downloadable` and `expires_at`.

Oskar maps `filename` to the card's title, `mime_type` (for example `application/pdf`) to the kind of file, `size_bytes` to the size, and `created_at` and `expires_at` to the two dates. He gets the object with:

```bash
curl https://api.anthropic.com/v1/files/$FILE_ID \
    -H 'anthropic-version: 2026-10-21' \
    -H "Authorization: Bearer $ANTHROPIC_API_KEY"
```